**Q: Our firm wants the top tier of the Claude Partner Network. My understanding is that it comes down purely to how many certified people we have. True?**

A: Certified headcount is only one part of it. Tier standing in the Claude Partner Network combines three things: certified practitioners, deployed customers and public customer references. The top tier, called Global Premier, requires 1,000 certified practitioners, 100 customers across three regions and 15 public customer endorsements. A firm with 1,000 certified people would still need to meet the customer and endorsement criteria. Anthropic's July 23, 2026 announcement set the next tier review, at which these criteria were to be evaluated across the network, for October 1.